**Q: I'm new to the browser tools in the beta Messages API. How does the model get a view of a page's structure so it can point at a specific button later?**

That job belongs to `read_page`, a tool in the browser toolset of the Claude Platform's beta Messages API, whose input type is `BetaBrowserReadPageInput`. It returns a structured accessibility tree of the page, or only the subtree rooted at the element given in its `ref` parameter. Elements in the tree carry references such as [ref_7], and later actions can use those references as targets. A reference target has this shape:

```json
{"type": "ref", "ref": "ref_7"}
```

References are scoped to the tab that produced them, and they become stale after navigation or a major re-render.